The tool runner in the Claude SDKs (beta) automates the loop of tool calls and tool results, and it runs tools as Claude calls them. Three needs point away from it: human-in-the-loop approval, custom logging, and conditional execution of tools. For any of these, a developer should use the manual loop, where the application's own code handles tool calls, tool results, and conversation management.